"Accessing Claude with the API" is the opening module of the Claude Academy course "Claude on Google Cloud". Its lessons are Accessing the API, Vertex AI Setup, Making a request, Multi-turn conversations, System prompts, Temperature, Response streaming, Controlling model output, and Structured data. Vertex AI is the Google Cloud service through which the course uses Claude. The module ends with the "Quiz on accessing Claude with the API".